Family historians use a genealogy agent, built on the Claude API, that works through parish records over dozens of turns. Its developer wants a lower bill and plans to move to a cheaper model, treating discounted rereading of old conversation text as an experiment for later.

The order should be reversed. Prompt caching, which bills already-cached input at the model's cache-read rate, is the first cost lever to apply on the Claude API. Each turn of the agent resends the whole conversation, and caching lowers the price of that resent input without lowering output quality. A model swap can cost quality, so it waits.

Caching is also permanent: it stays on while the developer tries every later lever. In Anthropic's measurements it was the largest single lever on every model and benchmark, cutting agent-loop cost several-fold at high hit rates. Those results are directional, so the developer still measures this agent's own savings.